Before a machine is rebuilt, a copy can be taken of what a user has in the Claude Office add-in: the add-in chat history, the skills, the registrations for MCP (Model Context Protocol), and the settings. The Claude for Microsoft 365 Install plugin, found in the Claude marketplace, makes this copy with its `/export-data` command.